**Turning off all web fetching, Code sessions included**

An administrator of Claude Desktop on third-party (3P) who wants Claude to retrieve no URLs at all, whether in the Claude tab or in Code sessions, makes two configuration changes. First, set the egress allowlist `allowedEgressHosts` to `[]`. Second, add `"WebFetch"` to `disabledBuiltinTools`. A third step applies where the organization's own MCP server handles Web Fetch: stop that server's fetches as well, because the allowlist doesn't limit requests that the server sends.